`build-agent`, a skill in Anthropic's Small Business plugin, tells Claude to test a newly written skill on a case whose answer the owner already knows, ideally the one they walked through, and to show the output next to the by-hand result. If the two differ, Claude fixes the skill and reruns it instead of asking the owner to accept a near-miss. The skill reasons that an owner who has seen a known-good result reproduced will schedule it, while one who hasn't will run and check it manually every time, which saves nothing.